**Q: I assumed that once a chat's messages count under `sessions`, the chat drops out of `chat.distinct_conversation_count`. Our Claude Enterprise Analytics API numbers suggest otherwise. Which is right?**

Your numbers are. Both `chat` and `sessions` are objects in `chat_cowork_unified_metrics`, returned by List User Activity for Chat and Cowork unified. With the session counting change of November 20, 2026, which reached chats gradually, a chat counts in `chat.distinct_conversation_count` on each day that it gets a message, even when that message itself counts in `sessions`. That figure could therefore be higher than before.

The session figure moved less predictably: `sessions.distinct_session_count` could be higher, or lower for some users. A drop for one person alongside a rise for others is consistent with the change.